Marisol builds a tutoring app, and its database holds the IDs of files stored with the Claude API. A bug wiped her own table of filenames and sizes, so she is left with IDs such as `file_011CNha8iCJcU1wXNR6q4V8w` and no idea which worksheet each one belongs to.

The Claude API's Get File Metadata endpoint answers that question. It belongs to the beta files part of the API reference, and it retrieves metadata, meaning descriptive details about a file. The call is an HTTP GET with the file's ID in the path:

```
GET /v1/files/{file_id}
```

Marisol loops over her saved IDs and sends one GET request for each. A sample successful response includes `filename`, `mime_type` and `size_bytes`, which are the columns that she needs to rebuild.